**Keeping AI-generated retail content on brand**

To keep AI-written product descriptions, marketing and social media posts consistent with its brand, a retailer can score the content for quality, watch for off-brand material or inconsistent messaging, send customer-facing outputs through approval workflows, and write brand voice guidelines and examples for AI training. These four measures are the best practices for brand safety and content quality in Anthropic's Enterprise AI Transformation Guide for Retail.